**Q: Am I right that grade level isn't what drives the choice of scaffold in Anthropic's `k12-lesson-differentiation` skill for social studies?**

A: That is right. The skill's social studies reference instructs Claude to choose the primary scaffold, the main support for a task, by the disciplinary thinking type and not by the grade level. Thinking types include chronological reasoning, primary source analysis, geographic reasoning and civic argument, and each has a matching scaffold. When the thinking type spans more than one category, the instruction is to pick the scaffold for whichever part is the harder lift for below-level students.